An EFS key can be revoked by the party that holds it, and the revocation applies to the traffic using that key. In Enterprise Frontier Safeguards (EFS), a platform (a business serving its own customers with Claude) may have a customer who holds their own bucket and, optionally, their own key. When that customer does hold a key, the customer can revoke it for the traffic that uses it.